About one in a hundred: that is the share of thrown script errors and Office-rejected calls for which the Claude add-ins for Excel, PowerPoint, Word, and Outlook send a diagnostic log record to your OpenTelemetry collector. Timeouts and scripts the add-in refuses to run are treated differently, with a record on every occurrence. A low number of script-error records from Claude for M365 thus understates how often they happen. Both rules concern scripts that Claude wrote for the `execute_office_js` tool.